Beatrix, head of IT at an engineering consultancy, has saved her Claude Desktop settings in the browser and assumes that every company laptop is now held to them. A colleague asks what actually keeps a laptop on those settings, and she realizes she never checked.

The Enterprise Admin Console, where Anthropic hosts an organization's Claude Desktop 3P configuration, delivers settings when a user signs in with a work account. The app then downloads what applies to that user and sends model requests to the consultancy's inference provider. The console alone, however, doesn't keep a device on the organization's settings. For that, Beatrix adds the device, network, and provider controls that she wants, and she does so before the first user signs in. These controls belong on her device preparation checklist, next to installing the latest Claude Desktop release and allowing the required hosts.